Aiko, a platform engineer, turned off her pre-approved shell commands for unattended Claude Code work and expected each command to be judged separately. Her team also uses Code Mode sessions, where code runs the shell commands, and she wonders whether her change alters what gets reviewed there.

Her setting is `autoMode.classifyAllShell`, which suspends Bash and PowerShell allow rules while auto mode is active:

```json
{
  "autoMode": {
    "classifyAllShell": true
  }
}
```

Auto mode is the Claude Code mode in which a classifier checks actions instead of showing routine permission prompts. In a Code Mode session, that classifier reviews the code that runs the commands, and this holds even with `classifyAllShell` on. It applies `hard_deny` and `soft_deny` rules to each piece of code as a whole, before the code runs. If Aiko needs to block one specific tool call made by the code, a `permissions.deny` rule is the tool for it.